`/feedback` is a command you use inside Claude Code to report a problem. Because it's entered within Claude Code, it is an option only if you can start a session. It is one of the routes for an installation or login problem that troubleshooting hasn't fixed; another is opening an issue in the Claude Code GitHub repository at https://github.com/anthropics/claude-code/issues.